A high school career counselor has a student who wants to be a novelist but fears that machines will leave no work for writers. The counselor is gathering opinions from business leaders for the student to weigh.

One comes from Sahil Lavingia, founder and CEO of Gumroad, an e-commerce platform for digital creators whose staff use Claude. In Anthropic's case study on Gumroad he said: "I don't think artists, writers, and engineers will be 'unemployed' by AI. Instead, they'll be promoted to directors, editors, and product managers."

Lavingia called this "an exciting future for humans who enjoy being creative and thoughtful." The statement is his prediction, part of his view that AI will empower human creativity rather than replace it, and the counselor can offer it as one CEO's forecast.